The deal-sourcing skill in Anthropic's anthropics/financial-services repository caps founder outreach emails at 4-6 sentences, on the grounds that founders are busy. It asks for a tone that is professional but warm and not overly formal, saying that founders respond better to genuine, concise outreach. Each email should reference the company's specific product, recent news or market position, and the skill says never to use generic templates.